Chronograph LP, a Claude marketplace plugin for private capital limited partner (LP) teams, includes four components: `chronograph-cashflow-forecast`, `chronograph-commitment-pacing-planner`, `chronograph-gp-meeting-prep` and `chronograph-look-through-exposure-scan`. Its listing also shows a set of agents that carry those same four names. Alongside the agents is an orchestrator, `chronograph-lp-analyst`, whose name does not appear among the four components.